**After-tool hooks skipped on older Claude Code versions**

If hooks that should follow a tool call never started once you interrupted the turn with a message, or a running one was cut off at that moment, check which Claude Code version you have. That was how `PostToolUse` hooks behaved before v2.1.319: a message that interrupted the turn kept them from starting and stopped any that were in progress.